# Troubleshooting: a Claude directory connector suddenly shows as custom

**Applies to:** connectors added from the Claude Connectors Directory, the catalog of MCP (Model Context Protocol) servers shared by claude.ai, Claude Desktop, Claude Mobile, Claude Code, and Cowork.

**Symptoms**

- A connector that you added from the directory is now labeled as a custom connector and no longer appears as a named directory connector.
- Its listing in the directory shows as not installed, even though you never removed it.

**Cause**

The provider of the service has updated the endpoint URL behind its directory listing. A typical case is a server that moves from `https://mcp.example.com/sse` to `https://mcp.example.com/mcp`. Providers do this occasionally, and it is a routine change on their side. Your connector no longer matches the updated listing, which is why Claude gives it the custom label.

**What to avoid**

Adding the connector from the directory again while the original is still in place does not replace it. You end up with two connections: the original, and a second one on the updated endpoint.

**Fix**

1. Remove the existing connector, the one now labeled custom.
2. Re-add the connector from the Connectors Directory.
3. Authenticate with the service again when Claude prompts you.

After these steps the connection uses the provider's new endpoint.